An on-demand compaction request, which is a beta Claude API call that asks Claude to summarize a conversation through `"compaction": {"type": "summarize"}`, should carry the same system prompt and the same tools as the rest of that conversation. If the ordinary turns were sent with a system prompt and tool definitions, the compaction call repeats them. A conversation that uses neither is compacted with neither.